**`upload_required`: the earlier upload request form**

The `resultType` value `upload_required` marked an upload request in the experimental MCP File Uploads and Downloads extension (`io.modelcontextprotocol/files`) before the extension adopted `input_required`. In that earlier form, the `uploads` list sat directly in the result. In the `input_required` form, the upload targets sit under `io.modelcontextprotocol/files` in the result's `_meta`. Claude accepts both forms from a connector's remote MCP server.